**Deciding on a cap before the session starts**

Realizing mid-run that an agent should have had a spend limit is too late in Claude Managed Agents (beta). A session that began uncapped stays uncapped, and trying to add a limit gets status 400. Lifting a limit is equally final. After this Python call, a second update that sets a new cap on the same session is rejected with 400:

```python
unbudgeted_session = client.beta.sessions.update(session.id, budget=None)
```

Only the budget on a deployment can be cleared with `"budget": null` and set again later; a session budget cannot.